Matching Claude Enterprise spending to individual people depends on the email in each per-user usage or cost report from the Claude Enterprise Analytics API. On API version `2026-10-21` the older `actor.email` is dropped without an error, and the address is read from `actor.email_address`. The same version changes activity summaries too: code that looped over `summaries` must now loop over `data`.